# Forecasting note: two shortcuts that overstate savings on Claude Managed Agents

A planner estimating token spend for Claude Haiku 5.5 on Claude Managed Agents may be tempted by two shortcuts. Anthropic's October 2026 test of 79 scripted agent tasks checks both. Its costs use list prices with 5-minute prompt caching and leave out session runtime.

## Shortcut 1: scale the old bill by the price cut

Token prices fell by up to 90% from Claude Haiku 4.5 to Claude Haiku 5.5. Indexing the Claude Haiku 4.5 cost at 100, that shortcut predicts as little as 10. The measured figure was about 25, a 75% fall.

Long prompts explain the gap. Prompts over 100,000 tokens pay higher long context prices. Only about 5% of Claude Haiku 5.5's requests were that long, yet they carried 73% of its cost. Forecast such requests separately.

## Shortcut 2: assume a large caching discount

Managed Agents applies prompt caching itself, so the useful comparison is one set of requests under two prices.

| Cached cost used as the baseline | Uncached cost ÷ cached cost |
| --- | --- |
| Each session priced alone | 1.7 |
| Token counts as recorded | 1.9 |

The uncached total charges every input token at the input price and leaves output tokens unchanged.

The 1.7 is modest because sessions had a median of 4 requests. Most input arrived as tool results on the second or third request, leaving only one or two later cache reads.

The recorded 1.9 is higher because the five attempts of each task ran side by side and read one another's cache entries. For sessions that do not overlap that way, 1.7 is the closer reference.